Self-published authors use a small Python service to put cover images on ebook storefronts. Its developer wrote `MyBrowser`, a driver for the beta browser toolset in the Anthropic Python SDK, and has just implemented `file_upload` in it. What remains is the constructor call:

```python
from anthropic.tools.browser import BetaLocalFilePolicy

browser = MyBrowser(
    backend,
    configs={"file_upload": {"enabled": True}},
    confirm=make_confirm(),
    url_policy=url_policy,
    file_policy=BetaLocalFilePolicy(
        upload_roots=["/task/uploads"],
        download_dir="/task/downloads",
        expose_download_paths=False,
    ),
)
```

`configs` switches the member on. `make_confirm()` is the developer's own function, and it returns a callable that answers `True` to run a call or `False` to refuse it. Enabling `file_upload` without `confirm` makes the constructor raise a configuration error. `url_policy` is the developer's check on `navigate` URLs. The covers belong in `/task/uploads`, because the SDK refuses any path outside the upload roots. This policy protects only a browser on the SDK process's filesystem.